**How to use the camera or microphone in an MCP App on Claude mobile**

Claude renders MCP Apps on mobile in a native WebView, which is `WKWebView` on iOS and `WebView` on Android. The design principles match the web, though the small viewport and touch input call for adaptations. Device access also differs by platform.

1. **Know what each platform allows.** On Android, MCP Apps get no camera, microphone, or location access. On iOS, an app can use the camera or the microphone once the user allows it.

2. **Request the feature.** On iOS, access depends on the app requesting the camera or the microphone in `_meta.ui.permissions`.

3. **Check whether your view embeds a site.** A view that Claude allows to embed a site can use neither the camera nor the microphone, even on iOS.

4. **Skip the capability check.** Claude on mobile doesn't report these features in `app.getHostCapabilities()?.sandbox?.permissions`. Gating your code on that field would hide a feature that might have worked. Call the browser API directly and handle a refusal:

```js
async function startRecording() {
  try {
    const stream = await navigator.mediaDevices.getUserMedia({ audio: true });
    return stream;
  } catch (err) {
    showTextFallback(); // your app's own fallback UI
  }
}
```

In this JavaScript example, `showTextFallback` stands for whatever alternative your app offers. That path covers Android users, iOS users who decline, and views that embed a site.